**Production deployment of the self-hosted Agent Proxy**

Deploying the self-hosted Agent Proxy to production involves four topics: runner registration, paths around the proxy, git and GitHub limits, and Kubernetes. The Agent Proxy is a public beta component for Claude Code self-hosted environments, and sessions on an organization's runners reach allowed hosts through it. Production deployment follows the initial setup, in which a team updates all of the environment's runners, sets up the proxy, points runners at it under the runner egress rule, and checks that they use it.